**`share_status`, `skill_name` and `user_id` filters**

Three `filter[]` dimensions on the Claude API's Get Skill Usage endpoint (Claude Enterprise plan, `read:analytics` scope) have their own value forms. `share_status` is one of `organization`, `private` or `public`. `skill_name` matches case-insensitively. `user_id` takes a tagged user id, the form beginning with `user_` that the endpoint emits in its responses. Each is written as `dimension:value`.

```http
GET /v1/organizations/analytics/skills?date=2026-03-02&filter[]=share_status:private
```